The lesson-planning server that an online tutoring company wrote for Claude assumes a whole session comes in along one path. It recognizes a session only if later calls arrive by way of the machine that carried the first call. The author wonders whether that assumption survives adding a second machine.

It has to go. On a Claude Enterprise MCP tunnel with several installs, each being a copy of the tunnel stack on its own cluster or host, any connected tunnel client can receive a request. A session can begin through one install and its next request can arrive at the other.

Each MCP (Model Context Protocol) server behind the tunnel must therefore accept a request for a session that started through another install. The author should make the lesson-planning server meet that requirement before adding the machine, and should give both installs the same routes.